An Asana app in the company's shared Slack channel turns each product question from the field into an Asana task, which an AI agent then picks up. Questions still go to Slack because it is the simplest place for sellers and customer success staff to ask. If approved guidance exists, the agent replies with source links. If no approved answer exists and the question points to a gap in the product, the agent creates a task in the product team's intake project and adds it to the backlog. Anthropic described this setup on September 29, 2026.